**My system prompt says "answer directly without deliberating." Why is Claude Fable 5.2 still thinking?**

That line was working because Claude Fable 5.1 usually follows a prompt instruction asking for less thinking. Claude Fable 5.2 (`claude-fable-5-2`) behaves differently: in Anthropic's testing, a line like yours didn't stop it from thinking at `medium` effort and above.

Delete the line when you migrate your Messages API code, and lower the effort level instead. Effort is the parameter that controls how deeply the model thinks, and its default on Claude Fable 5.2 is `high`. Don't try to switch thinking off in the request either. Adaptive thinking, where the model decides when and how much to think, is always on for Claude Fable 5.2, and `thinking: {type: "disabled"}` returns a 400 error.